**Tracing from three Claude Platform surfaces, announced October 14, 2026**

On October 14, 2026, developers building agents with Anthropic's tools gained a way to see their agents' steps in an observability tool. Three surfaces began offering OpenTelemetry (OTel) traces: Claude Managed Agents, the Messages API, and the Anthropic SDKs. Anthropic published the announcement under the title "Agent observability on the Claude Platform" and described the traces as available in public beta.